"Fetch the old events, then subscribe to new ones" sounded like the natural order to the developer of a knitting-pattern generator. A teammate asked what happens to an event that the agent emits after the fetch ends but before the subscription starts.

With Claude Managed Agents, the SSE stream has no replay and begins at the moment it is opened, so that event could be missed. A lossless reconnect opens the stream first and consumes it last. An open stream buffers server-side, which lets it wait while the client works through history. In TypeScript:

```ts
// 1. Open: buffering begins
const stream = await client.beta.sessions.events.stream(session.id)

// 2. Read the history
for await (const event of client.beta.sessions.events.list(session.id)) {
  // record event.id and handle each processed event
}

// 3. Consume the stream
for await (const event of stream) {
  // handle unseen IDs only; check terminal events every time
}
```

Any overlap between history and stream is removed by deduplicating on event ID.